Display & Video 360 Skills - Automations.app is a plugin listed in the Claude marketplace. It provides 12 AI agent skills for Google Display & Video 360, abbreviated DV360. According to its listing, the skills cover programmatic campaign planning, PMP deals, pacing, creative, Floodlight, reporting and experiments. Skills named in the listing include `dv360-campaign-planning`, `dv360-budget-pacing` and `dv360-creative-qa`.